**Q: I pull structured data out of documents with Claude on Amazon Bedrock, and I'm writing a new JSON schema for every job. Is there a shortcut?**

Yes. The Claude Academy course "Claude with Amazon Bedrock" teaches a flexible schema approach for this problem. You build one generic tool named `to_json` that accepts any object structure, and you reuse it for all your extraction tasks. The description of the fields you want moves out of the schema and into your prompt, so a new task needs a new prompt and no new schema.

The shortcut has a cost: the results are not quite as good as what a dedicated schema, written for one specific task, produces. Keep dedicated schemas for critical production extraction.